At a film production company, an assistant must flag which of 20 employees overspent their budgets. The first version fetches each person's expenses separately and drags every receipt line into the conversation.

Traditional tool use handles this check with 20 separate model round trips and pulls thousands of expense line items into context. Programmatic tool calling, where Claude calls the tool from code in a code execution container, replaces that with a single script. The script runs all 20 lookups, filters the results and returns only the employees who exceeded their limits. What Claude must reason over shrinks from hundreds of kilobytes to a few lines.

The change needs the code execution tool at `code_execution_20260120` or later, `allowed_callers: ["code_execution_20260120"]` on the expense tool, and a supported model such as `claude-sonnet-5-6`. Claude Haiku 4.5 is not supported.